A developer at a shipping company wants her agent to check with a dispatcher before running a tool. Her first attempt returns `true` or `false` from the approval callback, which doesn't match the expected type.

In the TypeScript Agent SDK (`@anthropic-ai/claude-agent-sdk`), the `canUseTool` callback replaces the interactive permission prompt. It normally answers with a `PermissionResult`, the result of a permission check. That type is a union of two object shapes, told apart by `behavior`: one is `"allow"` and the other is `"deny"`.

```typescript
canUseTool: async (toolName, input) => {
  if (toolName === "mcp__records__delete_record") {
    return { behavior: "deny", message: "The dispatcher declined." };
  }
  return { behavior: "allow", updatedInput: input };
}
```

Returning `null` (Claude Code v2.1.199 or later) is only for apps that already sent the `control_response` reply over their own channel, echoing `requestId`. In any other case, `null` leaves the tool call blocked indefinitely.